**Already running a secret manager? Using it for agent credentials**

Teams that operate HashiCorp Vault, Azure Key Vault, Google Cloud Secret Manager or AWS Secrets Manager can have self-hosted Claude Managed Agents put vault credential secrets there. Vault credentials are the stored credentials that agents use, and until you configure otherwise their secrets sit in the server's database. You make the choice in the server's settings file by adding a block called `secret_store`, with a `type` of `hashicorp_vault`, `azure_key_vault`, `gcp_secret_manager` or `aws_secrets_manager`.